A bot that upgrades dependencies runs weekly on the repository of a bus-timetable assistant. It merges any update it labels "minor" without human review. The maintainer, who calls Claude from Rust, asks whether that rule is safe for the `anthropic` crate.

For now it is not. The Anthropic Rust SDK follows semantic versioning (SemVer), a scheme in which the version number signals compatibility, in the form that Cargo defines at https://doc.rust-lang.org/cargo/reference/semver.html. The SDK is also in beta. Until version 1.0, a minor release can include breaking changes, so code that worked with one minor release may need edits for the next.

The maintainer takes `anthropic` out of the bot's auto-merge rule. Each minor update then arrives as a pull request, and a person builds the assistant and runs its tests before merging.